Frame it, Fill it, Show it and Change it are four headings that carry a multi-item shopping plan from its outline to later edits. Behind them sit three aims: a customer should grasp the plan at a glance, be able to alter a single piece, and act on it at a time of their choosing. Steps are decided before any products are attached. This is how `planning-goals` is built, a skill that instructs Claude in the shopping agent of Anthropic's anthropics/commerce-agents repository.